# Three parts of a signed request to Claude Platform on AWS

Claude Platform on AWS is the Claude API operated by Anthropic, with AWS supplying authentication, IAM access control and billing. A SigV4-signed request to it differs from an Amazon Bedrock request in where it goes, how it is signed and which headers it carries.

**Destination.** The host is `aws-external-anthropic.{region}.api.aws`, and the paths are those of the Claude API, in the pattern `/v1/{endpoint}`. Bedrock traffic uses other hosts: `bedrock-mantle.{region}.api.aws` for Claude in Amazon Bedrock, and `bedrock-runtime.{region}.amazonaws.com` for the InvokeModel and Converse APIs.

**Signature.** SigV4, the AWS request-signing scheme, remains a supported way to authenticate. What changes is the signing context. The service name is `aws-external-anthropic`, in place of `bedrock-mantle` or `bedrock`. The same string is the namespace for IAM actions, so permissions written under either Bedrock namespace have to be restated under the new one. Two STS actions are needed as well.

**Workspace header.** Inference requests and resource requests must include `anthropic-workspace-id`. Neither Bedrock integration has an equivalent, so migrated code has no existing header to rename and must add this one.

These three parts account for most of the request work in a move from `bedrock-mantle`. That integration serves the Messages API at `/anthropic/v1/messages` and streams with SSE (server-sent events), so its request bodies are already in the right format and its streaming format carries over. Its list of request changes has four entries: the base URL, the SigV4 service name, the added workspace header and the model IDs.